**Exercise: upgrade a one-shot Claude tool handler (Python SDK)**

The fragment below handles a Claude API response from `claude-opus-5-6`. A `tool_use` block is Claude's request for a tool call, and a `tool_result` block is the program's reply.

```python
block = next(b for b in response.content if b.type == "tool_use")
result = create_event(block.input)
```

Anthropic's "Build a tool-using agent" tutorial moves past a single hardcoded call by adding multiple tools, parallel tool calls and error handling. Find where the fragment falls short on each of the three, then rewrite it.

**Solution**

The fragment always calls `create_event`, whichever tool was named. It reads only the first `tool_use` block, and an exception would crash it. In the rewrite, `run_tool` is an application function that dispatches on the tool name.

```python
tool_results = []
for block in response.content:
    if block.type == "tool_use":
        entry = {"type": "tool_result", "tool_use_id": block.id}
        try:
            entry["content"] = json.dumps(run_tool(block.name, block.input))
        except Exception as exc:
            entry["content"] = str(exc)
            entry["is_error"] = True
        tool_results.append(entry)

messages.append({"role": "assistant", "content": response.content})
messages.append({"role": "user", "content": tool_results})
```

**Checklist for your own answer**

- *Multiple tools:* the code uses `block.name` to choose what to run.
- *Parallel calls:* every `tool_use` block gets its own `tool_result`. The assistant content is appended first, and one user message then delivers all the results together.
- *Pairing:* each result copies the unique `id` of its request into `tool_use_id`, which links the output to the call that asked for it.
- *Errors:* a failed call still yields a `tool_result`, with the error message as `content`. Setting `is_error` to true is the only thing that marks it as different from a success.